**Q: Status is `redeemed`, yet the usage still includes cache writes. Billing bug?**

That result is expected. Fallback credit on Claude Platform (beta, header `fallback-credit-2026-07-01`) doesn't credit the whole prompt of the retry. When `usage.fallback_credit.status` is `redeemed`, the credit covers only the part that the first model, the one that refused, read from its cache. Anything outside that part isn't credited, so a retry that succeeds and redeems its token can still be billed for cache writes.

The other status to know is `not_applied`. It means a check failed, `reason` names that check, and a corrected retry can often still redeem within 5 minutes.